# Help desk Q&A: the memory toggle in Claude Desktop on 3P

These answers cover Claude Desktop on third-party (3P), which uses the organization's inference provider, on deployments where sessions run on the device. Memory means the notes that Claude saves about a user and reads in later sessions.

**Why can't I move the Use memory in sessions toggle?**
If the toggle in **Settings > Your Claude** is off, locked, and labeled "Your organization manages this setting.", an administrator has turned memory off with the `mcp__memory` entry in the `disabledBuiltinTools` key.

**Claude's memory shows no notes. Did that setting erase them?**
No. The organization's entry leaves the page empty, but the notes are still on your device. Claude returns to using them once the entry is removed.

**Memory is on for my organization. How do I stop it without losing notes?**
Turn off **Use memory in sessions**. Claude Desktop 7.37095.0 or later then asks how to turn memory off, and the choice you want is **Pause memory**. Your files are kept, unread and unchanged.

**Does the pause apply to conversations that I already have open?**
In Claude Desktop 19.9903.0 and later, it applies from the next message in every task and Chat conversation on the device. In 20.24353.0 or later, it also applies to a turn in progress, except for a command or upload that Claude had already begun. Before 19.9903.0, sessions that you started with memory on can still read and save notes.

**Can I skip memory only once?**
Yes. In the message box of a new task, open the **+** menu and turn off **Memory**, and Claude won't use or update memory in that task. The option covers new chats in Claude Desktop 20.3155.0 or later.